On a read-only Claude Tag Bundle credential, `path_prefixes` is always `null`, because the Claude Tag API (beta, Claude Enterprise organizations only) doesn't show which paths such a credential matches. The SDKs express this as follows:

| Language | Field name | Value |
| --- | --- | --- |
| Python | `path_prefixes` | `None` |
| Rust | `path_prefixes` | `None` |
| Ruby | `path_prefixes` | `nil` |
| Go | `PathPrefixes` | `nil` |
| Java | `pathPrefixes` | `Optional.empty()` |
| PHP | `pathPrefixes` | `null` |
| C# | `PathPrefixes` | `null` |

The actual paths have to be checked in claude.ai.